# Two deployments, shared services: symptoms and fixes in self-hosted Claude Managed Agents

Each deployment of self-hosted Claude Managed Agents serves one tenant at one trust level, so organizations with several tenants or trust levels run several deployments. If those deployments use single sign-on, a secret manager, or a model gateway, they need to be kept apart in those services too.

**Symptom: a single sign-on token meant for deployment A also works on deployment B.**
Compare the `audiences` entries of the two deployments. Give each deployment entries that no other deployment lists, so that it refuses tokens meant for the others.

**Symptom: someone who shouldn't work at a trust level can start sessions in that level's deployment.**
Check who receives a role there. In a trust level's deployment, only callers allowed at that level should get one, and `default_role` should not be set. Holding a role opens the whole deployment: the caller can run sessions in every environment, with the network and files that the environment's workers can reach. Moving the sensitive work to another environment in the same deployment doesn't fix this, because environments don't keep trust levels apart. The server API key likewise reaches every environment.

**Symptom: the model gateway can't tell which deployment sent a call.**
A model gateway sends the server's model calls on to a provider. Under `inference.headers`, give each deployment its own value for a header such as `x-tenant-id`.

**Symptom: both deployments keep their secrets together in one secret manager.**
When a secret manager is configured, the server keeps the secret of each new vault credential there in place of the database. Keep each deployment's secrets apart in it, following the secret manager limits for self-hosted Claude Managed Agents.